**A timeout, then a 5xx, then what? Counting attempts in Java**

Imagine a Claude API request from Java that times out on its first attempt and gets a 5xx server error on its second. A third and final attempt follows, because an unconfigured Anthropic Java SDK client retries up to two times. Connection errors, 408 Request Timeout, 409 Conflict and 429 Too Many Requests qualify as well, unless an `x-should-retry` header says otherwise. All of this comes from the SDK's default retries.